**Claude Code: supported authentication types**

Claude Code accepts the following kinds of credentials for authentication:

- claude.ai credentials
- Claude API credentials
- Microsoft Foundry Auth
- Bedrock Auth
- Vertex Auth
- Anthropic profile credentials and Workload Identity Federation credentials
- Session tokens from a Claude apps gateway, the self-hosted gateway an organization can run for corporate SSO sign-in